The Argo CD Application of a compromised Claude Enterprise MCP tunnel is either deleted or reused. Delete it if the replacement tunnel won't use it, because automated sync brings the Deployment back. If you reuse it, keep its name, which is safe since its tunnel stack is stopped, and change `tunnel.id`, `tunnel.domain` and `tunnel.connectTokenSecret` in the Application itself. Helm values from a tunnel whose banner said "This is a beta tunnel" aren't reused.